# Design note: a long-document summarizer on Claude Sonnet 5.6

**Choice of model.** The service will call `claude-sonnet-5-6`, which Anthropic presents as the best combination of speed and intelligence. Its status is Active (latest). It launched on December 21, 2026, and retirement will come no sooner than December 21, 2027, which sets our minimum planning horizon.

**Input sizing.** We size documents at roughly 555k words, or 2.5M Unicode characters, per 1M tokens. That ratio describes the current tokenizer, introduced with Claude Opus 4.7. Our earlier estimate of about 750k words fits only models from before it.

**Alternates.** Claude Fable 5.2, Claude Opus 5.6, and Claude Haiku 5.5 match Claude Sonnet 5.6 with a 1M-token context window and 128K max output. A swap would change other properties. Claude Opus 5.6 shares the October 2026 reliable knowledge cutoff of Claude Sonnet 5.6, but Claude Fable 5.2 and Claude Haiku 5.5 have June 2026. Effort, the parameter that steers thinking depth, defaults on the Claude API to `high` for Claude Fable 5.2 and `medium` for the other three. Adaptive thinking, where the model decides how much to think, is marked always on for all of them except Claude Haiku 5.5, which is marked simply adaptive.

**Very long outputs.** The `output-300k-2026-03-24` beta header permits up to 300k output tokens on the Message Batches API for Claude Haiku 5.5, Claude Sonnet 5.5, Claude Sonnet 5, Claude Sonnet 4.6, Claude Opus 5.5, Claude Opus 5, Claude Opus 4.8, Claude Opus 4.7, and Claude Opus 4.6. Claude Sonnet 5.6 is not listed, so the design does not depend on it.

**Prototype.** Claude can produce a first version from a plain-language `/claude-api` request:

```text
/claude-api build a small app that uses claude-sonnet-5-6
```